**Q: If I click "Migrate accounts," does everyone's account move over automatically? Some of our teachers never read their notifications.**

The move isn't automatic, and those teachers need a warning. In a Claude for Teachers organization, clicking "Migrate accounts" with your domains starts a 30-day window. Every existing Claude account on your domain is notified, including individual Claude for Teachers accounts. Each account holder chooses to bring what they can, start fresh, or do nothing, and not everything can move. An account that does nothing closes at the deadline and is deleted along with its data, per Anthropic's data retention practices. Ask teachers to export and download their data before the deadline.